A new teammate on a wine-pairing app notices that every request carries both a menu description and a definition of the answer's fields. Out of curiosity she asks whether either one lingers on Claude Platform afterward, and whether the app's cellar-lookup tool is treated differently.

The app uses structured outputs, which make Claude's responses follow a schema. The feature has qualified Zero Data Retention (ZDR) eligibility, and restrictions apply to Covered Models. Under those terms, prompts and Claude's outputs are not stored, so the menu text and the suggested pairings are not kept. Only the JSON schema is cached, for up to 24 hours since last use; the period counts from the most recent use of the schema.

The same terms cover the cellar tool if it uses strict tool use (`strict: true` on tools), because that feature runs through the same grammar pipeline.